**Claude Cowork at Jamf: from chatbot to app framework**

Jamf is a large North American software company that manages and secures Apple devices for more than 70,000 customers worldwide. According to Anthropic's customer Q&A with the company, Jamf rolled out Claude Enterprise across all 16 of its departments. After that rollout, its engineering team found Claude Cowork and began replacing spreadsheets and checklists with guided, reusable workflows.

Claude Cowork gives Claude access to a user's local files and lets it complete tasks autonomously. Anthropic presents it as agentic capabilities for non-technical knowledge work.

Nick Benyo, Software Engineer on Jamf's Enterprise AI and Automation team, told Anthropic what made the product click for his team: "It stopped feeling like a chatbot and started feeling like a lightweight app framework." He named three pieces behind that shift:

1. **A visible checklist.** A Claude skill, which at Jamf means a guided workflow built in Cowork, can display a checklist that tracks progress through a multi-step process.
2. **The ask-question feature.** The skill can use it to pause and wait for real input from the person running it.
3. **MCP integrations.** These appear, in Benyo's words, "almost like a heads-up display."

Benyo considers each piece useful alone, but said that in combination they put structure, interactivity and live context in one place.

He also stressed reuse. In his account, anything built in Cowork is reusable by default, so the builder ends up with a tool that anyone on the team can pick up and run, rather than a one-off script.